**A state machine that rejects valid sequences**

Dmitri wrote a monitor for Claude Managed Agents (beta) that assumes every background job goes active first and is active again just before it ends. Some jobs trip its "unexpected order" alarm.

These jobs are workflow runs, background work that the session's agent starts. On `GET /v1/sessions/{session_id}/events/stream`, `workflow_run.status_running` is emitted when a run starts to execute and each time it resumes after being idle. `workflow_run.status_idle` is emitted each time the run goes idle, whatever the cause.

Both of his assumptions can fail. A run that starts idle emits `workflow_run.status_idle` first, before any running event. A run that ends while idle goes from that idle event to `workflow_run.status_ended` with no `workflow_run.status_running` in between. His monitor should accept idle as the first status, repeated switches between running and idle, and an ending reached directly from idle.